Has a new teammate accepted their invitation to your Claude Enterprise (claude.ai) organization yet? The Claude Admin API answers that with `GET /v1/organizations/invites/{invite_id}` for one invitation, or `GET /v1/organizations/invites` for the list. If plans change while the invitation is still unaccepted, `DELETE /v1/organizations/invites/{invite_id}` withdraws it. The invitation itself is created in the first place by `POST /v1/organizations/invites`.